An operations engineer at a podcast network drives Claude from shell scripts with `ant`, Anthropic's command-line tool. After trying to point the scripts at the company's AWS setup, the engineer sees no errors but cannot tell whether the switch took effect.

The `ant` CLI has no client to construct for Claude Platform on AWS, the Anthropic-operated access to Claude through AWS infrastructure. When both `AWS_REGION` and `ANTHROPIC_AWS_WORKSPACE_ID` are set, `ant` commands go to Claude Platform on AWS. The command `ant beta:worker` is the exception to that routing.

A quiet run proves little, because a missing workspace ID does not throw an error in the `ant` CLI. The setup is confirmed with `ant auth status`:

```bash
export AWS_REGION="..."
export ANTHROPIC_AWS_WORKSPACE_ID="..."
ant auth status
```

The first variable holds the AWS region, and the second holds the ID of the network's Claude workspace.